**Q: I've run payroll for years and know gray areas exist. My understanding is that Anthropic's hiring-screener skill won't make the call when it's unclear whether someone is a contractor. Correct?**

Correct. The hiring-screener skill, part of Anthropic's Small Business plugin, states that "Classification is not a guess." When it is genuinely unclear whether a role is employee or contractor, or whether it is exempt or non-exempt, the skill tells Claude to say so and point the business owner to their accountant or counsel. The skill gives two reasons: getting classification wrong is a real liability, and the skill is not the place to decide it.